**Where to subscribe to a participant's video in the Zoom Video SDK Linux example**

A bot that needs a user's video has a marked place to subscribe in the Zoom plugin's Linux session-join example: the loop over users whose video status changed. The example includes no subscription code there; it prints each user's name and leaves a comment. That loop sits in `BotDelegate::onUserVideoStatusChanged(IZoomVideoSDKVideoHelper*, IVideoSDKVector<IZoomVideoSDKUser*>*)`.

```cpp
IZoomVideoSDKUser* user = userList->GetItem(i);
if (user) {
    printf("[EVENT] Video status changed for: %s\n", user->getUserName());
    // Subscribe to video here if needed
}
```